Score losses of 13.3, 3.4 and 14.0 points, on the DRACO research benchmark, Humanity's Last Exam and an internal set of physics problems, came with typical-task time reductions of 84%, 30% and 47% in that order. Both the losses and the time and cost savings exceeded what Anthropic measured when it added an urgency sentence and a clock of elapsed seconds to the prompt. The setting responsible was effort: a single Claude Opus 5.5 agent on the Claude API run at `low` in place of its default, `medium`.